**What to do when Claude Code's change breaks a test**

A developer asks Claude Code for a change, runs the tests, and one of them fails. The tempting move is to reword the request and try again, but the advised path uses the evidence already on screen. Give Claude the failing test, or the stack trace if the code crashed, and tell it to fix that particular failure. The Claude Code champion kit describes this as the way to recover from an incorrect result: paste the failure back rather than rephrase.